Collecting an approval inside Zoom chat can rest on a card with buttons. After a request arrives, the card goes out; the user's click is followed by a status update, and notifying is the last step. Written out in full, the five stages are `Request → Send card with buttons → User clicks → Update status → Notify`. The partner-built Zoom plugin's `build-zoom-team-chat-app` skill calls this sequence the Approval Workflow Pattern.